Businesses that reach Claude through the API hand off whole tasks more often than consumers do. Automation patterns, in which AI receives a complete task instead of serving as a collaborative assistant, appeared in 77% of business API usage, while consumer usage hovered around 50%. Both figures come from the 2025 Economic Index, Anthropic's study of how AI is being used across industries.